**Parameters of `$.model.complete`**

`$.model.complete` in the Claude Code mods API sends one prompt to a model from a mod's hook. Pass it `model` and `prompt`; the `prompt` becomes the user message. An optional `system` becomes the system prompt and suits instructions such as a role or an output format. Further options include `maxTokens`, `timeoutMs` and `effort`, and the type declarations for your build list them all.

```javascript
const r = await $.model.complete({
  model: 'haiku',
  system: 'Reply with one word: bug, feature, or question.',
  prompt: e.args,
  maxTokens: 20,
  timeoutMs: 15000,
})
```